**Token usage over a date range, split by dimension**

When the question is how many tokens were used over a span of dates, with the figures separated by dimension, the beta organization Analytics API on the Claude platform has a GET call for it. It works on a date range, where endpoints such as `/skills` and `/plugins` work on a given day. Its name is Get Token Usage By Dimension.

```
GET /v1/organizations/analytics/usage
```